The flagged conversations at a board-game rules assistant turned out to be harmless, and the reviewer closed the ticket in the company's own tracker. Nothing was written back to the S3 bucket where the report had arrived.

That report was a Safety Case, a file that Enterprise Frontier Safeguards (EFS) on Amazon Bedrock places under `review-cases/` when automated review finds possible misuse of Claude. A finding of no violation is still answered. Whoever holds the bucket should save a JSON response as `review-responses/CASE_ID.json`, replacing `CASE_ID` with the Case's ID, within 7 calendar days of the Case's arrival:

```json
{
  "schema_version": 1,
  "case_id": "<id from the Case file>",
  "submitted_at": "2026-12-17T19:12:40Z",
  "determination": "no_violation",
  "policy_categories": [],
  "verdicts": []
}
```

These six fields are the only ones allowed. A response with any other field, such as the tracker's ticket number, is dropped.